`loadConfig()` is the function in the partner-built Zoom plugin's RTMS bot guide (Anthropic's knowledge-work-plugins repository) that reads a Real-Time Media Streams bot's retry settings from environment variables, the method the guide recommends for production. Each value is parsed with `parseInt` and falls back to a default through `||`:

```javascript
connection_timeout_ms: 
    parseInt(process.env.RTMS_CONNECTION_TIMEOUT_MS) || 10000,
```

The eight variables it reads are `RTMS_CONNECTION_TIMEOUT_MS`, `RTMS_CONNECTION_MAX_ATTEMPTS`, `RTMS_CONNECTION_RETRY_DELAY_MS`, `RTMS_RECONNECT_MAX_ATTEMPTS`, `RTMS_RECONNECT_BASE_DELAY_MS`, `RTMS_KEEPALIVE_INTERVAL_MS`, `RTMS_KEEPALIVE_TIMEOUT_MS` and `RTMS_WEBHOOK_WAIT_TIMEOUT_MS`.